# Worked example: which telemetry destinations cover a workspace?

Suppose an organization on the Claude API has two workspaces, Search and Billing, and four telemetry destinations, the objects used for OpenTelemetry export. An administrator calls the beta endpoint `GET /v1/organizations/telemetry_destinations` with the Search workspace's `wrkspc_...` ID in `workspace_ids[]`, the optional filter that returns only destinations covering at least one listed workspace.

A destination covers a workspace in any of three cases: its `workspaces.type` is `all`, its `include` list has the workspace, or its `exclude` list doesn't have it. Applying those rules gives this result:

| Destination | Workspace setting | Enabled? | Returned for Search? |
|---|---|---|---|
| A | `type` is `all` | Yes | Yes |
| B | `include` list has Billing only | Yes | No |
| C | `exclude` list has Billing only | Yes | Yes |
| D | `include` list has Search | No | Yes |

A matches because it applies to all workspaces. B misses because Search isn't among its included workspaces. C matches even though it never names Search, since Search isn't excluded. D shows that state plays no part: a destination in either state can match the filter.

The response's `data` array therefore holds A, C and D, ordered newest first.

Next the administrator adds Billing's ID to the same request. B now joins the result because it covers Billing, and C stays because covering one of the two workspaces is enough. All four destinations come back.

A third request uses an ID from some other organization on its own. Nothing is returned, not even A, because an ID outside the organization's workspaces matches no destination.